**Progress output of `evaluate_retrieval`**

`evaluate_retrieval` is the Python function that scores a retrieval pipeline against the evaluation questions in the Claude Cookbook guide "Retrieval augmented generation" (July 2, 2024). While it works, it prints running averages of precision, recall and Mean Reciprocal Rank (MRR) after every 10 items. The recorded run of Level 3, the pipeline with summary indexing and re-ranking, printed this line after item 60:

```
Processed 60/100 items. Current Avg Precision: 0.4444, Avg Recall: 0.7194, Avg MRR: 0.8889
```